Uploading a custom Agent Skill with no enclosing folder works in the current Claude Skills API: `SKILL.md` can be placed at the root, and the files are stored at the same paths as in an upload with a folder. Requests carrying the `skills-2025-10-02` beta header still need a top-level folder matching the Skill `name`. Code that read the folder name from a version object can use the Skill `name`, since the two are always equal in the beta. The field that the current API drops is `directory`.